September 18 was the date Anthropic gave for Enterprise plan members to gain an ability that Team plan members already had: making a skill or plugin they built available to their organization inside Claude. The claude.com changelog entry carrying that date is titled "Publish skills and plugins to your organization's library," and it described the feature as generally available on the Team plan when it was announced.